**Q: Claude Sheet export via Compliance API: every formula shows `#VALUE!`. Why?**

The Sheet's formulas could not be calculated in time. When the Compliance API's Download Code Artifact Content endpoint (`GET /v1/compliance/apps/code/artifacts/{artifact_id}/content` with `multi_file_format=zip`) exports a Claude Sheet, an Artifact with `artifact_type` `claude_sheets`, as an .xlsx file and the calculation doesn't finish in time, every formula comes with `#VALUE!` in place of its result.

A separate rule covers formulas that the .xlsx format can't represent. If a Claude Sheet uses a formula that an .xlsx file cannot hold, the export writes that formula as its result, so the cell in the exported file contains the value and not the formula.